**Finding the workflow scheme behind a Jira project**

To learn which workflow scheme a given Jira Cloud project uses, an agent passes the project's ID as `projectId` to `GET /rest/api/3/workflowscheme/project`. If the goal is instead to read the workflow definitions themselves, the jira plugin in Anthropic's claude-tag-plugins repository points to a different call on the platform API under `/rest/api/3/`, namely `GET /rest/api/3/workflows/search`.